**Description and rubric: aren't they the same thing?**

I'm new to Claude Managed Agents. The `user.define_outcome` event asks for a `description` and also a `rubric`. Can I paste the same text into both?

They have different readers and different jobs. In Outcomes, a Managed Agents beta feature, the writer is the agent that produces the deliverable and the grader is a second agent that checks it. The `description` tells the writer what to make. The `rubric` tells the grader how to check the result.

A research brief shows the split. The description can list "Demand charges" as a topic to cover, while the rubric demands a $/kW figure or a percentage of operating cost for that topic. Make the rubric more specific than the description, and keep the two in agreement about the artifact's location and format.